A mobile lead choosing which AI model to trust with a large rewrite wants to hear how another company decided. At etoro, the multi-asset trading and investing platform, the engineers made the first call in January 2026. "We realized that Opus was good enough to do a big part of the initial building process," said founder and CEO Yoni Assia in Anthropic's case study. The team selected two versions, Claude Opus 4.6 and Claude Opus 4.8, and worked through Claude Code to write most of the new mobile app. The study says judgment was what set Claude Opus apart for etoro. In Assia's words, "We feel it has the best taste and decision-making capabilities." That assessment is etoro's own view of those models.